With programmatic tool calling, Claude writes a script in a code execution container, and that script invokes the tools you defined without a model round trip for each call. Only select Claude models have the capability. Wherever it is offered, the entry point is the Messages API, and the request must include the code execution tool at version `code_execution_20260120` or later. Because the set of supported models differs from one platform to another, confirm that your model is supported on the platform you deploy to.